The scope `read:org_audit` shows up in the 403 message of any Claude Compliance API read endpoint, inside the `Needed one of:` list. It is there because this audit scope covers all of the API's read endpoints. Being read-only, it is an alternative for reads and not for deletes, whose messages name a required scope after `Needed:`. An organization data rejection shows it as the second option:

```text
Missing required scopes. Got: ['read:compliance_user_data'] Needed one of: ['read:compliance_org_data', 'read:org_audit']
```